Voice was one of the next pushes that Clara Park, a software engineer on Sendbird's AI/ML team, named for Delight.ai's customer support AI agents in an interview with Anthropic. She described it as an area "where latency isn't just a metric, it's the product." Latency here means the delay before the agent responds, and Park's explanation was that a small delay breaks the feeling of a real conversation.